**Handling a change that touches several packages**

A change that crosses package boundaries in a very large monorepo should be planned before anything else and then carried out within a single session. Responsibility for the setup shared across the repo should rest with one owner. Both points belong to the more careful setup that larger repositories need for Claude Code, as laid out in Anthropic's December 17, 2026 article "The path to an AI-native SDLC."